**Q: I figured Outtake bolted evals onto the Recon Agent once it hit production, like a final QA gate. Was that how it went?**

It went the other way. Anthropic's July 2026 article says Outtake integrated agent evals (evaluations of the agent on test scenarios) from the very beginning of building the Recon Agent, its autonomous cyber investigator on Claude. The team arrived at a strong eval suite that runs many scenarios at once. That suite let them make sweeping changes, like model upgrades and full memory-system refactors, safely and with confidence. The article notes that iterating inexpensively and responsively is particularly crucial in cybersecurity, where attackers adapt the moment they learn a defensive tool exists.